`hello` is the tool on the sample MCP server that proves the quickstart's MCP tunnel works end to end. MCP tunnels on Claude Platform are in research preview. The Python server defines the tool this way:

```python
@mcp.tool()
def hello(name: str = "world") -> str:
    """Say hello to someone."""
    return f"Hello, {name}!"
```

In a Claude Console session whose agent uses the tunnel, ask Claude: "Use the hello tool to greet tunnel." The session should show a tool call followed by its result, which verifies the tunnel.